A Claude app whose tools send emails, write to databases or delete files may be unsafe to run over a set of eval cases, and one whose tools read live state that has changed since may not give reproducible results. In those situations, and only those, grading shifts from the downstream effect to the tool calls and response text that the model produced. The technique is to stub the tools, replaying canned results if desired.